**Which files get a skill refused?**

*Q: New to this. I uploaded a small skill to Claude Desktop at work (it's the third-party, or 3P, setup with skill scanning on) and the app wouldn't save it. It's nowhere near large. What kinds of contents are rejected?*

Size isn't the only rule. While skill scanning is on, the app won't save a skill that contains a `.git` folder, a `.zip` file nested inside the upload, or a file of an unknown kind that isn't UTF-8 text.

Older versions are stricter. Before Claude Desktop 20.10192.0, `.so`, `.pyc`, `.pyo`, and `.node` files are refused as well. Before Claude Desktop 20.24353.0, so is any other version-control, build, or dependency folder, for example `dist`, `node_modules`, or `.venv`. The app tells you why it refused the skill, so start from that message.